Kenji asks an AI for advice on his CRISPR protocol and gets textbook suggestions he ruled out months ago. The next day he opens a new chat and has to describe his cell line and goals all over again.

The AI Fluency for Scientists (beta) course on Claude Academy explains the first symptom: AIs tend to give generic answers unless they have context about a person's work. One part of the course shows what an AI needs to know to be helpful and how to make that context persist between sessions, which addresses Kenji's daily repetition. By the end of that part, a learner has an AI that already knows their research, their methods and their goals, plus five experiments to try with it.